A team deciding whether Claude fits its product, or one that has already started building on Claude, is the intended audience for an Anthropic webinar led by practitioners. The speakers from Solve Intelligence and Blitzy come from teams that use Claude in production, and Anthropic says their insights are concrete and at the practitioner level. This on-demand session is titled "Building Products on Claude Opus 4.7."